**Recently blocked in `/permissions`**

**Recently blocked** is the list inside Claude Code's `/permissions` view that shows actions auto mode has blocked. Auto mode is the permission mode in which a classifier model checks actions before they run. From this list you can approve an action, which lets Claude retry it. Blocks are also counted: once there have been three in a row, or twenty in total, auto mode pauses and Claude Code returns to asking you.